The home-made health check at a construction firm is one line of logic: fetch the list of Claude plugins, and show green if the call works. It stayed green all morning while a second script announced that authors had removed the descriptions from all their plugins.

Both scripts misread the Plugins API for Claude Enterprise. When an organization's customer-managed encryption key is unavailable, reads and lists such as `GET /v1/organizations/plugins` normally still succeed, so success says little about the key. The encrypted fields (`description`, `display_name`, `manifest_version`, `release_notes`, and `components`) are returned as `null`, possibly on every plugin and version in the response. Such a `null` does not show that no value was declared. The second script should treat these values as unknown during the outage and compare them again after the key is restored.